Checking every answer before it is displayed is one part of how a Claude-based product keeps its output limited while passengers phrase questions however they like. The check compares each answer with the only sources allowed: the airline's flight data, its policies, and that customer's bookings. Requests outside those sources are declined. Claude Platform labels offerings promptable or non-promptable according to end customers' abilities, and limited output of this kind earns the non-promptable label. The example with this design is the airline support assistant.